**Q: I've been sending Claude single 5000px-wide scans without trouble. Now I want to send three in one request so it can compare them. Same size rules, I assume?**

The rules change once there is more than one image. When a Claude API request contains a single image, its height and width can each be at most 8000px, which is why your 5000px scans fit. When you send multiple images, the maximum height and width falls to 2000px. Your three scans would be over that limit, so resize each of them until neither side exceeds 2000px before you send them together. If you need to keep the full 5000px width, send one image per request, where the 8000px maximum applies.